# How to fit Claude Code's child processes to company machine rules

Claude Code starts other processes as it works, and two environment variables let an administrator shape how that happens: one for PowerShell and one for a corporate launcher.

**PowerShell execution policy.** Whenever Claude Code spawns PowerShell for a tool call, a hook or a status line command, it passes `-ExecutionPolicy Bypass` by default. The bypass is at process scope and exists so that `.ps1` scripts and module imports work on Windows installs that default to Restricted. If the machine's effective execution policy should govern these commands instead, set this before launch:

```powershell
$env:CLAUDE_CODE_POWERSHELL_RESPECT_EXECUTION_POLICY = "1"
claude
```

A policy enforced through Group Policy (`MachinePolicy` or `UserPolicy`) is never overridden by the process-scope bypass, whether or not the variable is set.

**Corporate launcher.** `CLAUDE_CODE_PROCESS_WRAPPER`, available from Claude Code v2.1.208, names a launcher as an argv prefix. Processes that Claude Code starts from its own binary, such as the background service hosting agent view sessions, then run through it. Windows ignores this variable.

1. Open user settings (`~/.claude/settings.json`) or managed settings. Project and local settings can't set this variable.
2. Add it to the `env` block. Don't use a shell export, because the detached background service has to inherit the value.

```json
{
  "env": {
    "CLAUDE_CODE_PROCESS_WRAPPER": "/opt/corp/launcher"
  }
}
```

3. Check for a `processWrapper` setting. It is the equivalent settings key (v2.1.210 or later), and the variable wins when both are present.
4. For people who use the VS Code extension, configure its `claudeProcessWrapper` setting, because the extension sets up its own launcher separately.